One ID has to appear in two places when you answer a Safety Case by file in Enterprise Frontier Safeguards (beta): in the file's name and in its body. For the case whose `id` is `rvc_01Hq3Zt8KpWv5NcR2yLbXs7D`, an Amazon S3 bucket needs this object:

```
review-responses/rvc_01Hq3Zt8KpWv5NcR2yLbXs7D.json
```

Google Cloud Storage puts a folder named after your Anthropic organization ID in front, giving `<organization ID>/review-responses/<case_id>.json`. Always take the `rvc_` ID of the Safety Case, Anthropic's request to investigate messages. The body field of the response file that must match the name is `case_id`.